In its US federal entries, the AI Governance Currency Watch, a reference file in Anthropic's AI Governance plugin (anthropics/claude-for-legal), reports that the EEOC's AI guidance from 2023 was still in effect as of May 2026. It advises watching for a notice-and-comment rule. The file also notes that executive orders change with administrations and tells readers to verify current policy.